Tom is the Primary Owner of a small publishing house's Claude Team plan. For a week he has been copying conversations into a shared document by hand to build an archive, and the job keeps growing.

An organization data export replaces that work. Primary Owners of Team and Enterprise plans start it from Organization settings > Data and privacy, either in the Claude web app or in Claude Desktop. Tom clicks his initials in the lower left corner of his account, opens that settings page, and clicks the "Export Data" button. The file doesn't arrive instantly, because there may be a small delay while the export is generated. Once it has been processed, Claude emails a download link to the address associated with Tom's account.